**What to do when a data policy and a named reviewer already exist**

Consider a company adopting Claude Enterprise that already has two things: a data-governance policy for this kind of content, and a security or compliance review that a named person runs. Such a company copies the policy's period into its retention setting, enables the Compliance API (which records conversation content and audit log events, and is generally available for Claude chat on Enterprise plans other than Public Sector organizations), and sends that record into the existing review. This combination is the default visibility posture for a rollout.